Which log holds a certificate trust error determines the case you pick in the forward proxy setup for a Claude Enterprise MCP tunnel. Begin at **Choose what the forward proxy inspects** and proceed to **Continue the deployment**. An error from the tunnel client takes the case for a running stack, whereas one from the setup component takes the case for a failed setup. The message in question reads `certificate signed by unknown authority`.